To discover every URL on a site from within Claude Code, a user can try a prompt such as "map all the URLs on example.com", which corresponds to a skill named map. To turn an entire website into local markdown files, there is a crawling skill, and crawls support semantic (meaning-based) content filtering. Both skills belong to Tavily, a plugin for Claude Code found in the Claude marketplace.